`cold-call-prep`, in the Law Student plugin of Anthropic's claude-for-legal repository, connects to the plugin's `case-brief` skill. When the student hasn't briefed the case yet, Claude is told to offer to run `/law-student:case-brief` before the cold-call prep begins. The skill's stated reasoning is that "A brief is a cold-call prep tool too."